**The `private` directive across `/v1/compliance/transparency_log/`**

`private` is part of the `Cache-Control` header on every response from the Access Transparency transparency log, a beta set of Compliance API endpoints that serves a signed, append-only record of Access Transparency events. The directive reserves caching for the client that sent the request. Alongside it, each response carries `Vary: x-api-key`, which names the request header that holds the Compliance Access Key. The deployment rule that follows is short: do not put a shared cache in front of these endpoints.